**Glossary: scheduled task terms for readers of the Claude Compliance API**

The session endpoints named in these entries are available only to Claude Enterprise organizations, and coverage of some products is in beta.

**Session.** One conversation with Claude. Its transcript is the sequence of user prompts, assistant responses, and tool calls and results.

**Remote session list.** The read-only listing from the remote session endpoints, the family that returns sessions running in the cloud in Anthropic-managed environments. A call needs a Compliance Access Key with the `read:compliance_user_data` scope.

**Cowork scheduled task.** A task whose cloud runs show up in the remote session list. Tasks that users set up in the unified Claude experience count as well, so their cloud runs are returned too. When a user deletes the task, the sessions of its runs are deleted along with it.

**Claude Code cloud scheduled task.** The other kind of task, and the one with a coverage gap: most of its runs are absent from the remote session list. A user creates one, for example, by filling in the scheduled task form and adding a repository, a GitHub event trigger, or an API trigger. The list can still return a run that belongs to a project in the new projects experience.

**Task versus run.** The distinction matters because the Compliance API handles the two differently. A covered run can be read as a session. The task itself is out of reach, since no Compliance API endpoint lists scheduled tasks, retrieves one, or deletes one. An integration can collect the transcripts of Cowork cloud runs, yet it cannot request the task behind them.